Rafael, a product manager at a lending platform, saw three finance themes listed for a Model Context Protocol (MCP) community group. He copied them into his roadmap as features that the protocol will ship, and he dropped a fourth concern of his own because it was not on the list.

Both moves misread the charter of the MCP Financial Services Interest Group (FSIG). Its discussion topics, which are auditability and operational control, data lineage and citation, and data handling, are illustrative examples of subjects relevant to MCP adoption in financial services. They are not predefined deliverables, so Rafael should not plan around them as promised outputs. The list is also not exhaustive and will evolve based on community interest. His fourth concern can be proposed in the agenda thread in `#financial-services-ig` on the MCP Contributors Discord.